The MyGeotab MCP plugin, according to its Claude marketplace listing, lets users monitor vehicles and analyze trips and driver behavior across their fleet in MyGeotab. The listing also names five areas that users can keep track of with it: safety exceptions, diagnostics, maintenance, EV (electric vehicle) charging and compliance.